A change to a shared Claude Cowork plugin should reach the whole team only when the cases that matter to you still hold up after the edit. When they fail, hold the update back. Running the evals, the checks on those cases, is a job for the plugin's named owner, and the check applies to each publish. The practice is called "evals before every publish," with the eval loop serving as the gate.